A point-of-sale vendor ships a menu-costing assistant to restaurant groups. The same build must run on Claude Models on Google Cloud (Google managed), Microsoft Foundry (hosted on Anthropic) and Microsoft Foundry (hosted on Azure), and chefs' long chats must shrink on their own everywhere.

Threshold compaction, in beta on the Messages API, summarizes older context at a token threshold. Seven models support it on all three platforms: Claude Opus 5.5, Claude Opus 5, Claude Opus 4.8, Claude Sonnet 5.6, Claude Sonnet 5.5, Claude Sonnet 5 and Claude Haiku 5.5.

Those seven are also the whole list for Microsoft Foundry (hosted on Azure), so that platform sets the limit. The vendor picks a default from the seven, then sends a `compact_20260112` edit in `context_management.edits` with the beta header `compact-2026-01-12`.